**`installation_preference` values in the Plugins API**

`installation_preference` carries an installation setting, which determines who can use an organization-owned Claude Enterprise plugin. On the plugin and marketplace objects, the same values appear in `organization_installation_preference` and `default_installation_preference`. A marketplace is a container of plugins.

| Value | Effect for members |
| --- | --- |
| `required` | Installed, cannot be removed |
| `auto_install` | Installed, can be removed |
| `available` | Can be installed on request |
| `not_available` | Hidden |